**The servers are down, and you still need to know who was paused**

Even with no server running, try to capture the pause state of a self-hosted Claude Managed Agents deployment before restoring its database. Start just the servers of the new release, and fall back to a post-restore read only if they won't come up. What you want is every agent showing `pausing` or `paused` in `status.type`, taken from all pages with an administrator's credential and refreshed right before the servers stop on Kubernetes. The request that supplies it:

```
GET /v1/agents?include_archived=true
```